Servers built on the Model Context Protocol (MCP) can be deployed on serverless and edge infrastructure because the protocol switched to a request/response model. Before the switch, it was bidirectional and stateful. The Claude changelog of July 28, 2026 calls this redesign the stateless core, and it is part of MCP's fifth spec release.